Monday morning and Friday afternoon are poor times for any outreach message, because messages sent then go unread. Better timing depends on who is reading. A healthcare practice suits early morning, ahead of clinic opening. A retail or hospitality business suits mid-morning and never a weekend. Office and professional services suit 8–10 am from Tuesday through Thursday, while trades and field services suit either 6–8 am or the hours after 5 pm. These windows, chosen around the reader's habits rather than the sender's convenience, are the recommendation of outreach-composer in Anthropic's Small Business plugin.